A commercial counsel once sent out an agreement with a schedule missing, and she now wants a fixed list to go through every time. The /signature-request skill in Anthropic's Legal Productivity Plugin has such a list, with seven items to verify before routing a document for signature:

```markdown
- [ ] Document is in final, agreed form (no open redlines)
- [ ] All exhibits and schedules are attached
- [ ] Correct legal entity names on signature blocks
- [ ] Dates are correct or left blank for execution date
- [ ] Signature blocks match the authorized signers
- [ ] Any required internal approvals have been obtained
- [ ] Document has been reviewed by appropriate counsel
```

Her earlier mistake falls under the second item. Redlines are tracked edits, so the first item fails while any remain open. A blank date is acceptable when it is left for the execution date. The checklist is the second step of the skill's workflow and comes before signing is configured.